Sessions that fail, hang or switch model for lack of access or quota are a risk on the self-hosted runner after Claude Code 2.1.354 changed its default Opus and Sonnet. The first remedy is to set two variables together, `ANTHROPIC_DEFAULT_OPUS_MODEL` and `ANTHROPIC_DEFAULT_SONNET_MODEL`. A session given `claude-opus-5-6` by name falls outside what they cover. When the gateway doesn't have that model, the choices are to add it to the gateway or to give the runner's settings a `fallbackModel` entry:

```
"fallbackModel": ["claude-opus-5-5"]
```